**The Stop button in the road trip planner**

The Stop button in Anthropic's road trip planner quickstart (anthropics/claude-quickstarts) maps to a real API verb. Pressing it POSTs a `user.interrupt` event to the Claude Managed Agents session behind the chat, through the route in `src/app/api/interrupt/route.ts`. The agent then winds down, and the `session.status_idle` event that follows on the stream flips the UI back to ready.